# Forum thread: "Should I clean the history before falling back from Claude Opus 5.6?"

**Question.** I use the Messages API on the Claude API. When `claude-opus-5-6` returns `stop_reason: "refusal"`, my own retry code sends the conversation to `claude-opus-5-5`. Do I have to delete the thinking blocks first? I don't want to pay for reasoning the second model can't use.

**Accepted answer.** Leave the history whole. When a conversation changes models, the API drops any thinking block the target model can't read, and it doesn't bill for that block. Keeping the blocks also helps later: if the conversation switches back, Claude Opus 5.6 reads its own blocks again.

Do expect the fallback model to work without that reasoning. Claude Opus 5.6's reasoning doesn't carry over to any other model, whether the switch is a refusal fallback or a rollback.

The opposite direction is more open. Reasoning reaches Claude Opus 5.6 from:

- Claude Opus 5.5, Claude Sonnet 5.6, Claude Haiku 5.5 and earlier models in those classes
- Claude Fable 5.2 and Claude Mythos 5.2, the only Fable and Mythos models that qualify

So the turn that Claude Opus 5.5 handled stays usable when you return to Claude Opus 5.6.

**Follow-up.** Does splitting traffic between the two models give me more rate limit?

**Reply.** It doesn't. On the Claude API, Claude Opus 5.6 shares its rate limits with Claude Opus 5.5, custom limits included. One limit is separate: Claude Opus 5.6 has its own ramp limit, so shift heavy traffic onto it gradually.